HumanLayer (F24), Ambral (W25) and Vulcan Technologies (S25) are three Y Combinator (YC) startups that built their companies with Claude Code. They are the subject of the founder story "How three YC startups built their companies with Claude Code," which Anthropic's Founder's Playbook lists among its resources. The story examines how the three used Claude to get prototypes to market fast and to scale AI-powered platforms with agentic coding workflows.